Late on a Friday, a site reliability engineer at a travel startup is asked whether a teammate's ask for more spending room has been settled. She has a terminal, an API key and the ID of the ask, and she does not want to write a program for a one-off check.

One curl command against the Claude API does it. Get Spend Limit Increase Request, a beta organization endpoint, retrieves a spend limit increase request by its ID:

```bash
curl https://api.anthropic.com/v1/organizations/spend_limit_increase_requests/$SPEND_LIMIT_INCREASE_REQUEST_ID \
    -H 'anthropic-version: 2026-10-21' \
    -H "Authorization: Bearer $ANTHROPIC_API_KEY"
```

She sets `SPEND_LIMIT_INCREASE_REQUEST_ID` to the request's ID and `ANTHROPIC_API_KEY` to her key. The key travels as a Bearer token in the `Authorization` header. The reply is JSON, and the example response includes a `status` field.